`AWS_REGION` and `AWS_DEFAULT_REGION` are the middle tier of region lookup for Bedrock clients in the `anthropic` Python SDK 1.x. `AnthropicBedrock` and `AsyncAnthropicBedrock` try three sources in sequence:

1. the `aws_region=` argument
2. `AWS_REGION` / `AWS_DEFAULT_REGION`
3. the region configured for the boto3 session / `aws_profile`

The variables therefore lose to an explicit argument and win over the profile. If none of the three yields a region, construction raises `ValueError`.